The run-and-grade step of an eval, a test that models take, starts by producing answers. Run your prompt on every case (an input with its expected answer) with each model you're testing, and save every answer to a file. In Claude Academy's demo recorded in August 2026, the fictional consultancy Meridian ran its extraction prompt on all 50 cases with Claude Haiku 4.5, Claude Sonnet 5, and Claude Opus 5. When an LLM judge, a second model, grades those answers, save each verdict next to its answer so you can check the judge by hand later.